**`--channels` with console authentication**

`--channels` is a Claude Code flag that began working with console authentication, meaning an API key, in version 2.1.128 (May 4, 2026). One condition applies: console organizations that have managed settings must enable it explicitly by setting `channelsEnabled` to `true`.

```
channelsEnabled: true
```